`ambient` is an optional boolean on task messages in the TypeScript Agent SDK, such as `SDKTaskStartedMessage`, and it requires v0.3.247 or later. A value of `true` marks a task that isn't part of the session's work, for example one that Claude Code runs for its own operation. Live-update watchers count as ambient as well, even those the user asked for. Leave ambient tasks out of activity indicators.

```typescript
if (message.type === "system" && message.subtype === "task_started") {
  if (!message.ambient) {
    console.log("Active task:", message.description);
  }
}
```